**Decision guide: leave tool calls to Claude, or require one?**

In Claude tool use, the `tool_choice` setting determines whether Claude has to call a tool. The right approach depends on the workload and on the model.

*When only some questions need the tool, use `auto`.* Claude then judges each request itself, and this is also the default behavior with tools. A search assistant is the typical case. In the Claude Cookbook "Tool choice" notebook (published May 15, 2024), Claude Haiku 5.5 skipped a mock `web_search` tool for "What color is the sky?" and "Who won the superbowl in 2022?", and called it for "Who won the most recent Miami Grand Prix?", where its knowledge might have been out of date. With the Anthropic Python SDK the request took this form, where `system_prompt` holds guidance on when to search, `messages` holds the user's question and `web_search_tool` is the tool's definition:

```python
from anthropic import Anthropic

client = Anthropic()
response = client.messages.create(
    system=system_prompt,
    model="claude-haiku-5-5",
    messages=messages,
    max_tokens=2048,
    tool_choice={"type": "auto"},
    tools=[web_search_tool],
)
```

*When a call is always wanted and the model is Claude Haiku 5.5, force it.* That model accepts `{"type": "tool"}`, for one particular tool, and `{"type": "any"}`, for one of the provided tools.

*When a call is always wanted and the model is Claude Opus 5.5, Claude Sonnet 5.5 or Claude Fable 5.1, forcing is unavailable.* These models return a 400 error for both forced values. The alternatives are to keep `tool_choice: {"type": "auto"}` with an explicit instruction naming the tool, to add `"strict": true` to the tool definition, or to use structured outputs via `output_config.format`.